# Troubleshooting: a latency benchmark ran with the wrong credential or base URL

**Symptom.** A billed timing run, started from Claude Code to benchmark a Claude API application, turns out to have used a credential or a base URL different from the application's.

**Cause.** The shell that Claude Code runs in may carry Claude Code's own credential and base URL. A benchmark that picks up whatever the shell provides can use those in place of the application's values.

**Fix.** Open the application's config or the code that sets up its requests, and find the credential variable and base URL there. Confirm that the timing run uses exactly those, and state both before starting it.

**Prevention.** The `/claude-api latency-optimize` workflow builds this check into the steps before its first billed run:

1. Work out the expected spend. Benchmarks against the live API cost real money, and token counts from logs or code, priced at current Claude API rates, yield the estimate.
2. Obtain the user's approval. Without a yes, nothing billed runs. A series of runs needs one approved budget, not repeated approvals.
3. Recommend the cheapest run that can answer the question, and say in one line what runs, how many requests, about how long, and with which credential variable and base URL.

**Unattended sessions.** A user who is leaving gets those same details in the plan beforehand. If the code does not establish which credential and base URL the application uses, that run is skipped.

**If the spend is refused.** The investigation carries on using estimates only. The same holds when the request for approval goes unanswered.